**Q: My headless Linux bot will feed its own audio and video into a Zoom Video SDK session. I was planning to join first and attach the fake mic and camera afterwards. That works, doesn't it?**

The order should be reversed. For the Zoom Video SDK for Linux, the Zoom plugin's singleton-hierarchy guide says to set virtual devices, the objects that inject custom data, in the session context "BEFORE joining". The session context is the structure you pass to `joinSession`. Use `virtualAudioMic` for custom microphone audio, `externalVideoSource` for custom video, and `virtualAudioSpeaker` for a virtual speaker in headless setups. `MyMic`, `MyVideo` and `MySpeaker` are the guide's names for your own classes.

```cpp
session_context.virtualAudioMic = new MyMic();
session_context.externalVideoSource = new MyVideo();
session_context.virtualAudioSpeaker = new MySpeaker();

sdk->joinSession(session_context);
```